**The Microsoft Dataverse Plugin for Coding Agents**

The Microsoft Dataverse plugin appears in the Claude plugin marketplace on claude.com. It is built for coding agents, and its purpose is to connect those agents to Microsoft Dataverse. The plugin's listing describes Dataverse as the enterprise-grade data platform behind Dynamics 365 and Power Platform.

Eight areas of work fall within the plugin's stated scope:

1. Record CRUD (create, read, update, delete)
2. Bulk data operations
3. Advanced queries
4. Schema and metadata
5. Administration
6. Security
7. Environment management
8. Solution lifecycle

These areas are reached through three kinds of workflow: MCP (Model Context Protocol), CLI (command-line interface), and SDK (software development kit). Four specific tools stand behind those workflows. They are the official Dataverse MCP server, the Dataverse CLI, the Python SDK, and the PAC CLI. Two of the four are command-line tools, one is a server, and one is a development kit.

According to the listing, a person who uses the plugin works entirely in natural language. The listing names five kinds of outcome: building tables and forms, importing or generating data, querying and analyzing records, deploying solutions across environments, and managing the tenant. It says that this way of working extends from initial setup through production deployment, and that the user has no need to toggle between multiple tools and skills along the way.